**Can I use `status: "completed"` or `"failed"` on ordinary, fast tool calls, or do those values drag in the whole async setup?**

You can use them on their own. On the Claude API, the first result of any tool that your application runs may carry `status` `completed` or `failed`. Such a call ends with its first result, and it doesn't need the wait tool, the `wait_20261101` entry that lets Claude wait for async results. For example:

```json
{
  "type": "tool_result",
  "tool_use_id": "toolu_01",
  "content": "227 passed, 1 failed: test_login",
  "status": "completed"
}
```

`completed` means the same as sending neither `status` nor `is_error`, and `failed` matches `is_error: true`. The wait tool becomes mandatory when `messages` contain a running result or a late result.